"We only send pictures, so there's no patient text to worry about," says the developer of a midwifery practice's charting helper. The app photographs handwritten prenatal notes and has the Claude API turn them into typed summaries.

Pictures count. For HIPAA purposes, protected health information (PHI) is any individually identifiable health information, whatever its format. On the Claude API it typically shows up in three places:

- Message content, meaning both prompts and Claude's responses
- Attached files such as images and PDFs
- File names or metadata associated with message content

Here the photographed notes, the summary Claude writes back, and any file name carrying a mother's name can all be PHI. The practice needs HIPAA readiness: a signed Business Associate Agreement (BAA) with Anthropic and a HIPAA-enabled organization. It should then send this material only through features that the BAA covers.